**Multi-turn caching pattern: breakpoint positions**

The multi-turn prompt caching pattern for the Claude Messages API uses two explicit `cache_control` breakpoints: one on the long system prompt block and one on the last text block of the newest user message. Earlier turns stay unmarked, yet a request within 5 minutes still reads previously cached blocks and refreshes their lifetime. Python arguments to `client.messages.create(...)`:

```python
system=[
    {"type": "text", "text": "...long system prompt",
     "cache_control": {"type": "ephemeral"}}
],
messages=[
    # ...long conversation so far, unmarked
    {
        "role": "user",
        "content": [
            {"type": "text", "text": "Good to know."},
            {"type": "text", "text": "Tell me more about Mars.",
             "cache_control": {"type": "ephemeral"}},
        ],
    },
],
```